One group of calls under the Claude API restrictions on limited sandboxes fails only when the API key belongs to a Claude organization other than the one running the session. With a key from the session's own organization, these calls from a Claude Managed Agents (beta) cloud sandbox with `limited` networking are not affected. Swapping in the session organization's credential is not an acceptable fix, though. A request that reads a session belongs to this group.